`DestroyZoomVideoSDKObj()` is the final SDK call in the partner-built Zoom plugin's Video SDK Linux bot example. While `running` is true, the program stays alive in a loop that sleeps 100 milliseconds per pass. Once the loop ends, it leaves the session, cleans up the SDK and then destroys the SDK object, in that order.

```cpp
while (running) {
    std::this_thread::sleep_for(std::chrono::milliseconds(100));
}

sdk->leaveSession(false);
sdk->cleanup();
DestroyZoomVideoSDKObj();
```